Organizations with HIPAA, zero data retention, or FERPA are among those that cannot use skills delivered by MCP servers while the feature is in beta. Some other organizations, including those with customer-managed keys, cannot get skills from connectors. Both lists are given as examples of the organizations affected, and both come from Anthropic's November 24, 2026 Claude changelog entry on Skills over MCP.